**Design note: separate the transcript from the rendered view**

*Context.* Our chat client calls the Claude API with Resumable Messages, which is in beta. When Claude refuses partway through a turn, another model can take the turn over, either through our retry with a resumption token or through server-side fallback. A `fallback` block then appears in the `assistant` content, ahead of the second model's output. Today the client renders directly from the array that it sends as `messages`, so hiding something means deleting it.

*Problem.* After a takeover, the screen and the request need different contents. The second model restarts any refused text that had no tool result after it. The user should see only the restarted version, so the earlier copy has to leave the display. That same copy has to stay in `messages`. One shared array can't meet both requirements.

*Decision.*

- **Transcript.** This store holds complete content blocks and feeds `messages`. Each complete block goes back to the API on later requests in the form in which it arrived. That includes the `fallback` block and the text that the user no longer sees. No code path edits, merges or drops these blocks.
- **View.** This layer is derived from the transcript and carries a hidden flag per block. When text restarts after a `fallback` block, the view hides the superseded copy and the transcript is untouched.
- **Request builder.** It continues to attach the `resumption-2026-10-08` beta header to later requests once a fallback has happened. Finishing the taken-over turn is not a signal to drop the header.

*Boundary.* The return-as-received rule covers complete blocks. An incomplete block is never seen by the other model and is removed from the view. In a server-side fallback stream, such a block closes with `incomplete: true` and is left out, and the `fallback` block takes its `index`.